A failed install of the `cma-sandboxes` Helm chart for Claude Managed Agents (beta) can come from a missing required value. The chart has to know the cluster type (`gke`, `eks`, or `generic`), the addresses sandboxes must not reach, and that the Claude API is public. The install guide says when `egress.clusterIsPrivate: true` stands in for the address list. These values go in `cma-values.yaml`:

```yaml
platform: generic
egress:
  clusterCIDRs:
    - 203.0.113.10/32   # Kubernetes API endpoint
  cmaServer:
    public: true        # Claude API address is public
```